Dario, a graduate student in geology, is working on his laptop in the library when Claude asks him to confirm who he is. His passport is at home and his phone battery is dead, so he wants to know what to gather before starting.

Identity verification on Claude requires two things from someone verifying as an individual. The first is a valid government-issued photo ID, and it has to be the physical document, in hand. The second is a phone with a camera, because he may be asked to take a live selfie with it.

For Dario, that means going home for the passport and charging the phone. The scan of the passport saved on his laptop will not work, and neither will his student ID, since copies and non-government IDs are not accepted.